Kofi administers developer machines and wants Claude Code to change files only in the folders that a session is working in. Until now he has relied on a note asking developers to watch each edit.

Claude Code has a setting for this: `permissions.blockWritesOutsideWorkingDirectories`. It blocks writes outside the session's working directories. A blocked write produces a message such as:

```
<path>: Writes outside the working directories are blocked (permissions.blockWritesOutsideWorkingDirectories)
```

There is a second effect that Kofi should tell his developers about. While the setting is on, writes to Claude Code settings files are blocked too, so asking Claude to edit one results in:

```
Writes to Claude Code settings files are blocked while permissions.blockWritesOutsideWorkingDirectories is on
```

Both messages name the setting, which makes the cause easy to identify.